**Q: Can one slow task really distort a whole latency benchmark?**

Yes, and Anthropic's internal set of 70 physics problems shows it. There, a single Claude Opus 5.5 agent was given a "time matters" sentence and an elapsed-time clock added before every request. Its average time fell 14%, while the typical problem (the median of per-problem time ratios) took only 7% less time. The whole average saving came from one problem, on which the agent without the sentence and clock ran code for about half an hour per attempt. With that problem removed, average time was about the same with and without the changes, so the 14% figure overstates what the clock did across the set.